**Questions and answers: human oversight in agentic coding**

These answers give the position of Anthropic's 2026 Agentic Coding Trends Report on the place of people in agentic coding, meaning development in which AI agents write code.

*Can coding work be handed to AI?*
Some of it can. The report says that more routine coding tasks can be delegated to AI. It adds that humans are still reviewing the code, which makes the work highly collaborative and not "fully delegated."

*Why does the report insist on that wording?*
It holds that the difference between full delegation and collaboration matters for how organizations approach AI adoption, and also for how they think about the evolving role of engineers.

*How much supervision does AI need?*
The report cites research as clear on this point: AI is a constant collaborator, but effective use of it depends on active supervision and validation. High-stakes work is where the report says this applies especially.

*How is oversight supposed to scale?*
The second of the report's four priorities for 2026 addresses this. It calls for scaling human-agent oversight through AI-automated review systems, whose purpose is to focus human attention where it matters most.

*Is the long-term aim to take people out of the process?*
The report says no. It locates the key to success in understanding that removing humans from the loop is not the goal. The goal it names is making human expertise count where it matters most.